A deputy director who owns his bureau's Claude for Government organization opened his own profile and saw that he had no seat. The usual advice is to ask the organization's owner, which left him wondering whom an owner is supposed to ask.

He can handle it himself. When an organization owner without a seat views their own profile on the **Account** tab, the page links straight to **Admin → Users**. Following that link takes him to the place where he can assign himself a seat. The step is needed because ownership and Claude usage are granted separately, and until he has a seat he can sign in and see the portal but cannot send messages to Claude.